# Design note: what a Claude Code subagent starts with

A Claude Code subagent works in its own context window, and several frontmatter fields in its definition file shape what it has when it begins.

**Adding skills.** The `skills` field preloads Skills at startup. What arrives is each skill's complete content, where a description alone might have been expected. This is the field for preloading; putting `Skill` in `tools` is not the route. The list is not exclusive either: the subagent may still invoke project, user and plugin skills it doesn't name, using the Skill tool.

**Removing CLAUDE.md.** With `omitClaudeMd: true`, available from Claude Code v2.1.271, the user, project and local CLAUDE.md files stay out of the initial context. It fits a subagent whose delegation prompt supplies everything it needs. Managed policy files load anyway, except for managed subagents, which organization administrators deploy. The field has no effect when the agent is the main session agent through `--agent` or the `agent` setting.

**Adding MCP servers and hooks.** `mcpServers` extends whatever servers the subagent inherits. An entry is either the name of a server already configured, such as `"slack"`, or an inline definition keyed by server name with a full MCP server config as the value. `hooks` declares lifecycle hooks scoped to this one subagent. Plugin subagents ignore both fields.

**Carrying knowledge forward.** `memory` selects a persistent memory scope, `user`, `project` or `local`, and so enables learning across sessions.

```yaml
---
name: log-summarizer
description: Summarizes the logs named in the delegation prompt
omitClaudeMd: true
memory: project
---
```